**Edit authentication** and **Author authentication** are the two labels for the control that changes a Claude connector listing's Anthropic-held OAuth client after submission. To reach it, open the listing's submission detail page in the developer portal at claude.ai/directory/manage, go to **Connection & authentication**, and click whichever label appears there. If the listing is already published, a new client ID waits for a reviewer. Leave the old client working on your authorization server, because people who connected earlier signed in with that client.